An IT support technician, Malik, gets a ticket from a colleague on the company's Team plan. Her budget workbook is plainly open on screen, yet when she asks Claude in Word to quote its figures, Claude doesn't see it.

She is trying to work across Microsoft 365 apps, the feature that lets the Claude for M365 add-ins read from one app and write in another. When Claude misses an open file, Malik checks two things. First, the Claude add-in must be activated in the app that holds the file, which here is Excel. Second, working across apps must be on: in the add-in's Settings, the toggle is "Let Claude work across files".

Team and Enterprise plans default that toggle to off, and it is per-device, so he enables it in each add-in she coordinates from. Once it is enabled, connected-app indicators appear in the sidebar when other sessions are linked.